# Questions about ongoing work in Claude Code

Claude Code can keep work going in a background session, on a watched pull request, or as a cloud scheduled task. A different command handles each.

**I detached a session and it is still running. How do I get back to it?**
Run `/resume` and select it in the picker, or pass its ID or name. Your terminal attaches to the running background session, and the conversation you were just in moves to the background.

**Where did my previous conversation go?**
Press `←` with the prompt empty. That returns you to agent view, which includes the conversation you left.

**Why did `/resume` refuse on an older install?**
Versions before v2.1.285 declined to resume a running background session. They told you to use `claude attach` to open it, or to stop it first.

**Can Claude look after my pull request?**
The `/ship [level] [pr] [+bot]` skill does this. It begins by committing and pushing where it can, opens a pull request when the branch lacks one, and reviews the change. GitHub, GitLab, Bitbucket, and Azure DevOps are supported. Claude then watches the pull request in that session, pushing fixes when reviewers leave feedback or checks fail. Enter `/ship stop` to end the watch.

**How do I manage scheduled work in the cloud?**
Use `/schedule [description]` to create, update, list, or run cloud scheduled tasks. Claude takes you through the setup conversationally, and you can ask how a task's recent runs went. These tasks were formerly named routines, and `/routines` remains an alias.